**In the Zoom plugin's GTK sample I assume I have to convert every YUV frame to RGB myself before SDL can show it. Correct?**

That step isn't needed. In the GTK example from the partner-built Zoom plugin (anthropics/knowledge-work-plugins), `VideoRenderer::renderFrame` hands the YUV data directly to `SDL_UpdateYUVTexture`, and SDL handles the color conversion. The `VideoRenderer` class keeps three SDL members: `SDL_Window* m_window`, `SDL_Renderer* m_renderer` and `SDL_Texture* m_texture`. After the texture is updated, `renderFrame` clears the renderer, copies the texture and presents it:

```cpp
SDL_RenderClear(m_renderer);
SDL_RenderCopy(m_renderer, m_texture, nullptr, nullptr);
SDL_RenderPresent(m_renderer);
```

The plugin's Qt example differs on this point, since it converts each frame to RGB with its own `convertYUV420ToRGB` function.